**`claude plugin eval` and personal configuration**

`claude plugin eval` (Claude Code v2.1.269 or later) doesn't load your personal Claude Code configuration into a run. Your user settings file, hooks, `CLAUDE.md` files, MCP servers, other installed plugins, memory, and skills are all absent. If a test case depends on a skill, agent, hook, or MCP server, ship it in the plugin under test. A case's `scaffold_script` is no substitute, because it can supply only files and git state.